Tool use on the Claude API has three basic parts. Tools are described with a tool definition schema, the request can set `tool_choice` to one of its options, and the application handles tool results. Claude Platform also supports async tools, meaning asynchronous tool calls, which Anthropic documents on their own set of pages alongside the tool use overview.